**The `--google-cloud-*` flags of the `ant` CLI**

The `--google-cloud-*` flags are global settings in the `ant` CLI for Claude Models on Google Cloud (Anthropic managed). There are four:

- `--google-cloud-project`
- `--google-cloud-workspace-id`
- `--google-cloud-location`
- `--google-cloud-base-url`

On that platform, they are used instead of `--workspace-id`, which sends the `anthropic-workspace-id` header, and instead of `--base-url`, which overrides the API base URL.